A team's pull request format is the thing attendees teach Claude Code when they write a skill for the first time in Anthropic's virtual session. Once written, the skill is put to use straight away: the pull request for the ticket is opened with it. This exercise is part of the Claude Code Level 1 workshop and illustrates its habit of turning what you repeat into a skill.